**`from_env()` on cloud platform clients in the Claude API Rust SDK**

`Client::from_env()` and `ClientBuilder::from_env()`, on a cloud platform's client in `anthropic::platforms`, find the default AWS or Google credentials. They are the recommended starting points for platform clients in the Claude API Rust SDK. `Client::builder()` behaves differently: it doesn't look for any credentials. This Amazon Bedrock example needs the `bedrock` Cargo feature:

```rust
let client = anthropic::platforms::bedrock_mantle::ClientBuilder::from_env()
    .region("us-east-1")
    .build()?;
```